The Agility CMS MCP server, which gives AI assistants authenticated access to Agility instances, includes a group of tools for discovery and lookup. Its Claude marketplace listing names `get_available_instances`, `get_current_user`, `get_locales` and `get_containers`. The list also has two sitemap tools, `get_sitemap` and `get_sitemaps`, and two page-related lookups, `get_page` and `get_page_models`. They are part of the 27 tools that the listing counts.